**Q: Wildcard CORS on an MCP Server Card endpoint: bad idea?**

It's acceptable for cards. SEP-2127 (created 2026-01-21), the proposal that charters MCP Server Cards, states that wide-open CORS (cross-origin resource sharing) is fine when serving them:

```
Access-Control-Allow-Origin: *
```

The reason is the content. A Server Card describes a remote Model Context Protocol server using only public, read-only metadata. That depends on the card staying public-safe: servers MUST NOT put credentials, internal network topology, proprietary logic, or user/session-specific data in it. The statement covers Server Cards specifically, and the normative CORS requirements are maintained in the `modelcontextprotocol/experimental-ext-server-card` repository.